**Command deadlines in a persistent bash session**

A command deadline is a time limit that an application sets on each command it runs for Claude's bash tool on the Claude API. It guards against a weakness of sentinel-based sessions. A sentinel is a unique line that the long-lived bash process prints after each command to mark where the output ends. If a command never completes, for instance because it waits for input, the sentinel never arrives and the session stays blocked forever. For that reason every command gets a deadline.